**Worked Example: Two Linux Developers Prepare for rust-analyzer-lsp**

Priya and Tomas share a Rust project and want to use rust-analyzer-lsp, a plugin from the `plugins` folder of Anthropic's anthropics/claude-plugins-official repository on GitHub. The plugin is a Rust language server for Claude Code, and what it supplies is code intelligence and analysis. Priya works on Ubuntu, and Tomas works on Arch Linux.

**Checking the files.** Their first question is whether the plugin covers their code. The only extension it lists as supported is `.rs`. The project's Rust code is in `.rs` files, so those files match.

**Priya's install.** Both developers decide to get rust-analyzer from their distribution's package manager, the system tool that installs software packages. The plugin's README groups Ubuntu with Debian and gives an `apt` command for the pair, so Priya runs:

```bash
sudo apt install rust-analyzer
```

A teammate on Debian would type the identical line.

**Tomas's install.** Arch Linux has a separate entry that uses `pacman` with the `-S` flag, so Tomas runs:

```bash
sudo pacman -S rust-analyzer
```

**What they passed over.** The package manager is a listed option for Linux, but it is not the method the README recommends. That label goes to rustup, the Rust toolchain manager, through `rustup component add rust-analyzer`.